`thinking: {type: "enabled", budget_tokens: N}` is manual extended thinking, and Claude Fable 5.2 returns a 400 error for it. Messages API requests written for Claude Opus 4.6 or earlier remove it and choose an effort level in its place. The same requests also lose `temperature`, `top_p` and `top_k`. In Python, with `params` as a request dictionary that used a thinking budget:

```python
for key in ("temperature", "top_p", "top_k", "thinking"):
    params.pop(key, None)
```

With no `thinking` field, Claude Fable 5.2 runs adaptive thinking.